# Questions and answers on federation rules in the Claude API

**How much of the Federation API concerns federation rules?**
Federation, part of the Claude API's beta organization reference, has 13 endpoints in three groups. Five belong to federation issuers (create, list, get, update, archive), five to federation rules (the same five operations) and three to federation rule workspaces (add, list, remove). Eight of the 13 therefore sit under `/v1/organizations/federation_rules`.

**Which request creates a federation rule?**
A POST to `/v1/organizations/federation_rules` creates one.

**How are existing rules listed?**
The path is the one used for creation, `/v1/organizations/federation_rules`, and the method is GET.

**How does a workspace get added to a rule?**
The request is POST `/v1/organizations/federation_rules/{federation_rule_id}/workspaces`, where `{federation_rule_id}` identifies the rule.

**Can the workspaces of a given rule be listed?**
Yes. GET `/v1/organizations/federation_rules/{federation_rule_id}/workspaces` returns them, on the same path that accepts additions by POST.

**What archives a rule?**
Archiving is a POST to the rule's path with `/archive` on the end: `/v1/organizations/federation_rules/{federation_rule_id}/archive`.

**Do these calls differ in the credential they need?**
They do not. Creating, listing and archiving rules, and adding or listing a rule's workspaces, all require an OAuth access token with the `org:admin` scope. Admin API keys are not accepted.